An operations analyst tracks how many Claude sessions her organization starts each week. The chart built on her telemetry feed drops after an update, yet nobody reports using Cowork less.

The drop may come from a change in counting that arrived with Claude Code 2.1.326. Cowork cloud sessions now hold the organization's OpenTelemetry export until the first turn of the session. A session that is opened but never receives a message sends nothing at all.

As a result, the `claude_code.session.count` metric can fall without any change in real use. When she compares weeks before and after 2.1.326, she should expect Cowork cloud sessions that got no message to be missing from the later figures.